**More than 80 countries**

Electronic health records across more than 80 countries use SNOMED CT, according to a Claude marketplace listing that also ranks it as the most comprehensive clinical terminology in the world. Both statements are the listing's own claims. They introduce SNOMED International's connector for giving Claude direct access to the terminology, which is named SNOMED CT Terminology.